The client-attrition-risk skill, one of seven in the Zocks Advisor Intelligence plugin for Claude, finds the clients a financial advisor is quietly losing from their own book. It looks at households that have gone silent for longer than their usual rhythm and ranks them, using factors that include how each household felt last time. Like the plugin's other skills, it refuses to run without the Zocks MCP connection.